**My assumption: anything other than "Linked" in the Verification Portal means the cloud account isn't linked. True?**

Only half the time. Anthropic's Verification Portal can show four statuses besides Linked on the **Linked accounts** page, and two of them belong to accounts that are already linked.

| Status | Linked? |
| --- | --- |
| **Waiting for verification** | Not yet |
| **Verification failed** | Not yet |
| **In progress** | Yes |
| **Taking longer than expected** | Yes |

The last two describe a step that follows linking, in which Anthropic shares your existing user profiles with the account. **In progress** means that the sharing is still under way, and **Taking longer than expected** means that it has stalled.